How does a client tell a pause from the end of a dynamic workflow run in Claude Managed Agents (beta)? A run paused at the session budget can resume and send more status events, so `workflow_run.status_idle` isn't final. Only one status event is always last. It identifies the run with `workflow_run_id` and reports the outcome in `result`, and its name is `workflow_run.status_ended`.